Monday morning brought two screenshots into the chat channel of a veterinary appointment service. Two admins had each clicked **Refresh** on a linked cloud account in Anthropic's Verification Portal, and neither click had linked a Claude Platform organization. Their manager wanted one fix for both, but the remedy depends on the exact message.

The first screenshot read “No Claude Platform organization was found for this account”. If the organization was created recently, clicking **Refresh** again in a few minutes is the step to take.

The second read “The Claude Platform organization on this account is already managed under another Verification Portal profile”. That admin should sign in as an admin of that organization or contact Anthropic support.

So when **Refresh** doesn't link a Claude Platform organization, read which of these two messages appeared before doing anything else.